**Questions and answers for a team considering the G2 MCP server**

*Which jobs is it meant to support?*
Four are named in the G2 listing on the Claude marketplace. By that account, teams can use the server to prioritize accounts automatically, personalize their outreach, inform their messaging and uncover market trends.

*What data do those jobs rest on?*
They rest on data from the G2 platform, which the listing calls "trusted, first-party buyer data." The stated aim is to turn that data into action.

*What part does AI play?*
Summarizing is the role the listing describes. It says the G2 MCP server lets AI summarize customer sentiment, competitive interest and in-market buyer research, all taken from G2.

*How many tools does the server offer?*
It offers nine. Those with names about categories are `list_categories` and `show_category`. Products are named in `list_products`, `list_my_products` and `show_product`, and reviews in `list_product_reviews` and `show_product_review`. The last two are `browse_product_buyer_intent` and `browse_competitive_intelligence`.

*Whose claims are these?*
The four team uses, the three summary subjects and the description of the data as trusted and first-party all come from G2's plugin listing on the Claude marketplace, found at claude.com/marketplace/plugins/g2.